**Q: I'm a backend developer sizing up Floot's Claude plugin. I take it there are dedicated tools for the database, including something for SQL. Correct?**

Correct. The Floot plugin's tool list in the Claude marketplace includes `execute_sql`, whose name refers to SQL, along with `query_database` and `pull_database_schema`. A fourth tool, `provision_resource`, is named for resources. These sit alongside Floot's claim that every project comes with a database, as well as user sign-in, file storage, email and push notifications, so that no servers need to be set up. Floot is a plugin for building and hosting websites and mobile apps with your own Claude subscription, and Claude writes each app's code inside a Floot project.